**First time setting up Claude's IP allowlist. How do I avoid locking people out?**

**Answer:** Build the complete list before anything is saved. IP allowlisting (beta) applies to the whole organization, so an address you leave off loses access to the covered endpoints and to the Claude Console.

1. For every network your organization uses, gather the public addresses or ranges that traffic leaves from. Include both IPv4 and IPv6.
2. Have an organization admin enter all of them, and only then save the allowlist.

Treat home and mobile connections with caution, since their addresses can change without notice. If you use Claude Managed Agents (beta), the covered endpoints include those for agents, sessions, and vaults, and allowlisting works there only on the first-party Claude API.